**Q: Some of our users just can't get into meetings from the browser, and I honestly can't tell what's my bug and what's a Zoom restriction. Which codes point to restrictions?**

The Zoom plugin for Claude, in Anthropic's knowledge-work-plugins repository, lists five platform-restriction errors in its reference for the Zoom Meeting SDK for Web:

- `3603` NOT_SUPPORT_WEBCLIENT: web join is not allowed, and an admin must enable the web client.
- `3608` TSP_NOT_SUPPORT: TSP audio is not supported on web, so use computer audio or phone.
- `3611` USE_DESKTOP_OR_MOBILE: browser join is disabled, so use the Zoom desktop or mobile app.
- `3620` EMAIL_BLOCKED: an admin has blocked the email, so contact the account administrator.
- `3621` NO_RESPONSE_FROM_WEB: the server timed out, so retry the request.